Grace, a tech lead at an education startup, has her AWS role ready and is drafting the outline of a new pipeline job. She wonders what tells Claude Code to go through AWS, which container image to pick, and how to keep the job off merge request pipelines while she experiments.

The Amazon Bedrock job example for Claude Code GitLab CI/CD, a beta integration maintained by GitLab, gives her all three settings:

```yaml
claude-bedrock:
  stage: ai
  image: node:24-alpine3.21
  rules:
    - if: '$CI_PIPELINE_SOURCE == "web"'
  variables:
    AWS_REGION: "us-west-2"
    CLAUDE_CODE_USE_BEDROCK: "1"
```

The job variables set `CLAUDE_CODE_USE_BEDROCK` to `"1"` and name `us-west-2` as the Amazon Bedrock region. The image is `node:24-alpine3.21`, and the single rule matches only pipelines whose source is `web`. This excerpt leaves out the `id_tokens:`, `before_script` and `script` parts, which the complete job also needs.